**Q: So with Verisk's Claude plugin you just ask in ordinary language? And what's it supposed to help with?**

Yes, ordinary language is how it is described as working. According to its Claude marketplace listing, Verisk Underwriting Intelligence lets users do three things through natural-language interactions: explore information, analyze risk and support underwriting decisions. The tagline on the listing says the same in brief: "Ask questions. Get underwriting insights from Verisk." Note the verb in the third purpose, which is to support underwriting decisions. These are the listing's own claims about the plugin, which is offered to authorized customers and designed for insurance professionals such as underwriters, actuaries and product teams.